**Q: We've just turned on the IP allowlist in the Claude Console. My colleague says we still need to think about how long our keys stay valid. Is she right, or are we covered now?**

She is right. The Claude Console IP allowlist, in beta since Anthropic's November 5, 2026 announcement, controls the places an API key can be used from, but it puts no limit on how long the key keeps working. For that reason Anthropic recommends combining the allowlist with one of two other measures: a short key expiration, or Workload Identity Federation. The allowlist handles location by refusing requests to covered services from unlisted addresses, and the pairing is meant to address the time dimension that the allowlist leaves open.